A bug gets reported in a Slack thread, or a team finishes talking through a feature, and the next step is writing code. That task can be handed off on the spot by tagging Claude, which is able to start a session of Claude Code, the agentic coding tool, drawing on the context around the tag. The product that makes this handoff from Slack possible is Claude Tag.